A script written for a Claude Console (Claude Platform) organization will not carry over whole to Claude Enterprise (claude.ai). Calls to the shared member and invite endpoints remain possible with an Enterprise Admin API key, but several Admin API areas are marked not available to Enterprise organizations. These are workspaces, API keys, rate limits, and the other Console Admin API endpoints that the two organization types do not share.